A tool that was turned off on a flagged Claude Managed Agents agent remains present in sessions that began before the change, since each session retains its starting tools. Fixing the agent alone therefore leaves those sessions as they were. To close the gap, interrupt whatever is running, then go through the agent's sessions one at a time, updating the tools or archiving. Risk detection investigations end with this step, updating existing sessions.